Every time Grace asks Claude for a draft, she retypes the same paragraph: the charity's tone is warm and direct, these are the preferred terms, these are the donors she is writing for. She would like to say it once.

Anthropic's Marketing plugin allows this through configuration. Users can set three things in a local settings file: their brand voice, their style guide and their target personas, the profiles of the audiences they write for. The purpose is personalized output.

Once those are configured, commands like `/draft-content` and `/brand-review` apply the brand standards automatically, without prompting each time. For Grace, that means `/draft-content` writes with the charity's standards applied and `/brand-review` checks against them. Without a configured style guide, `/brand-review` asks about the guidelines or gives a generic review for clarity, consistency and professionalism.